**Controlling what the Claude Code summary keeps**

*Can I tell Claude Code which parts to remember when it summarizes? I don't want it guessing.*

Yes. Add instructions after the `/compact` command:

```
/compact focus on the auth bug fix
```

`/compact` replaces the conversation with a structured summary. When Claude Code compacts automatically, it has to guess which parts of the history matter. With instructions attached, the summary holds on to what you picked, in this example the work on the auth bug fix. The best moment to run it is before you start a long new task, ahead of the automatic pass that triggers as the context window fills.